When a native addon will not load in an Electron app that uses the Zoom Meeting SDK, a developer can confirm that platform binaries actually exist in the package/runtime paths, rebuild the native modules for the Electron version the app runs on, and check that the Electron/Node ABI, or application binary interface, is compatible. The Zoom plugin for Claude lists these three steps in its Electron troubleshooting page "Common Issues" under the heading "Native addon load failures".